To download one ClinicalTrials.gov record as JSON, curl can call the API v2 studies endpoint with the trial's NCT id, shown here as NCT01234567:

```
curl -o ~/trial-forecast/uploads/records/NCT01234567.json "https://clinicaltrials.gov/api/v2/studies/NCT01234567?format=json"
```

The file lands in `uploads/records/`, the place for registry records. Documents go beside it in `uploads/docs/`, and results appear in `outputs/`. Together these three directories form the run folder used by Clinical Trial Forecast, Anthropic's Claude Science skill in the `anthropics/life-sciences` repository.